**Q: A batch of routine deadline reminders surely goes out without my sign-off, yes? I already approved the same ones last time.**

No, the regulatory-legal plugin's gap-surfacer skill, in Anthropic's claude-for-legal repository, still requires per-send confirmation for batch reminders. That means Claude shows you what it is about to send and waits for your yes. Previewing the batch, for example "you're about to send 12 DMs", and waiting for that yes counts as confirmation. Silently firing the batch does not. An earlier approval doesn't carry over either, since the skill rules out sending just "because it was sent yesterday." To avoid repeat nags, the skill also has Claude record reminder timestamps in the tracker.